The settings file for a language-tutoring app's self-hosted Claude Managed Agents server already names an Azure Key Vault, but nobody has allowed the server to touch it. The developer wonders whether the permissions have to be written from scratch.

They don't. The release archive ships a role definition in its `iam/` directory:

1. Replace `SUBSCRIPTION_ID` in `azure-key-vault-role.json`.
2. Create a custom role from the file.
3. Assign the role on the key vault to the identity that the server runs as.

The role covers the whole key vault, so use one dedicated to this deployment, with Azure role-based access control.

Before relying on the key vault, run the check against it, where the server runs and with the server's environment. On a host:

```bash
./cma-server validate-store -config /etc/cma-server/config.yaml
```

It creates, reads, and deletes a test secret. A passing run ends with a line that says `pass` and exits with code `0`.